**Q: If dependabot opens a pull request in a repo I've listed, the daily-brief agent includes it like any other PR, doesn't it?**

Not with the example preferences. The Exclusions part of `preferences.example.md`, in the daily-brief quickstart of anthropics/claude-quickstarts, reads: "Skip bot messages, dependabot pull requests, and anything in a thread the reader already replied to." That names three things for the agent to leave out. Dependabot pull requests are one, messages from bots are another, and the third is anything in a thread where the reader, the person receiving the brief, has already replied. The agent, which runs on a schedule on Claude Managed Agents and posts to Slack each weekday, reads these exclusions at the start of every run.